**What to confirm before distributing a slash command**

Handing a Claude Code slash command to others calls for outside testing, feedback folded in, a current README and examples. It should also perform acceptably, have no security issues, report errors helpfully, format output well and be fully documented. It must cooperate with other commands, manage state, and work with hooks and MCP where those apply. Missing or invalid arguments, absent files, special characters and long inputs need handling too. In order, these are the Distribution, Quality, Integration and Edge Cases categories of the pre-release checklist in plugin-dev's command-development skill, in anthropics/claude-plugins-official.